**Auto mode (Claude Code)**

Auto mode is the Claude Code permission mode in which Claude works without routine permission prompts. A background safety check screens most actions while the task proceeds. When that check blocks something, Claude usually finds a safer approach or asks you for the go-ahead. Like the other permission modes, which set how much oversight you keep, Auto mode is reached by pressing Shift + Tab.